**Q: On Windows, does Claude Code expand `${CLAUDE_PLUGIN_ROOT}` with backslashes or forward slashes? I'd expect backslashes everywhere.**

Mostly forward slashes. On Windows, most paths that Claude Code substitutes for plugin variables (`${CLAUDE_PLUGIN_ROOT}`, `${CLAUDE_PLUGIN_DATA}`, `${CLAUDE_PROJECT_DIR}`) look like `C:/Users/you/...`.

Two cases keep native backslashes:

- An exec-form hook, meaning a hook that lists its arguments in `args`
- A hook that runs through PowerShell

The second case covers more than hooks that ask for PowerShell, because PowerShell is the default shell on Windows when Git Bash isn't installed. A plugin hook on such a machine therefore gets backslash paths by default.